**Common gaps in an eval cost figure**

Three slips distort the price of one eval pass for a Claude API app. Leaving out judge calls undercounts a model-graded eval. Applying first-party prices to traffic on Bedrock, Vertex or similar uses rates that should have been looked up. Billing cached reads as base input overstates them, since they are cheaper, by an amount that varies with the model. The sound method totals `usage` over every case, from recent results or else a small sample run, and multiplies by that provider's per-token prices to get the one-pass, one-rep cost.